**The cleanup instruction for Claude coding agents**

A cleanup instruction tells Claude to delete the temporary files it made while iterating. It applies to agentic coding with Claude's latest models (current models include Claude 4.6 and later), which sometimes create files for testing. Anthropic's sample wording is:

```text
If you create any temporary new files, scripts, or helper files for iteration, clean up
these files by removing them at the end of the task.
```

The removal happens when the task ends, which minimizes the number of new files left behind.